False alarms and missed breaks are both possible when logged requests are compared to find out whether a model switch invalidates replayed `thinking` blocks on the Claude API. The risk applies to harnesses that give each model a different system prompt. There, a pair marked as broken may be accepted, while a pair marked as clean may be rejected under preserved thinking. Only the API's actual response settles the question, so probing the API is the required confirmation of whatever the consecutive-request diff reports.